`next_page` is the response field of the Claude Code Analytics API, part of Anthropic's Admin API, that carries an opaque token pointing to further records. Its companion field `has_more` says whether any remain. While `has_more` is `true`, copy the token unchanged into the `page` query parameter of the following request. Once `has_more` comes back `false`, every page has been read.

```bash
curl "https://api.anthropic.com/v1/organizations/usage_report/claude_code?\
starting_at=2025-09-08&\
page=page_MjAyNS0wNS0xNFQwMDowMDowMFo=" \
  -H "anthropic-version: 2026-10-21" \
  -H "x-api-key: $ANTHROPIC_ADMIN_KEY"
```